**Green tests, broken button**

Elena, a frontend developer, has been caught before: the tests passed, the types checked, and the signup form still failed once the app was actually running. She now starts the app by hand after every change Claude Code makes.

Two bundled skills in Claude Code confirm changes against the running app instead of tests alone:

- `/run` launches and drives the app so she can see a change working.
- `/verify` builds and runs the app to confirm a code change does what it should, without falling back to tests or type checks.

After Claude edits the signup form, Elena types this at the prompt:

```
/verify
```

When she simply wants to see the new form in action, she types `/run`.